A reviewer at an accounting firm opens a model with a long page of tests and does not want to read every cell to find the ones that failed.

In a model built with the 3-statement-model skill from Anthropic's anthropics/financial-services repository, the Checks tab uses conditional formatting, which colors a cell automatically according to its contents. A cell containing a pass indicator gets a green fill, a cell containing a fail indicator gets a red fill, and a cell containing a warning gets a yellow fill. Difference cells have their own lighter pair of colors: light green when the difference equals 0, and light red when it does not.

The reviewer scans for red, yellow and light red fills and starts with those cells.